A project manager at a game studio must sketch the stages of a move from Google's cloud to Amazon's on a planning board. She wants to know what comes first and what comes last.

The Migration to AWS plugin, listed in the Claude plugin marketplace on claude.com, structures a Google Cloud Platform (GCP) to Amazon Web Services (AWS) migration as five phases, in this order:

1. Discover: parse Terraform files to inventory GCP resources.
2. Clarify: gather migration requirements through a structured questionnaire.
3. Design: map each GCP service to its AWS equivalent.
4. Estimate: project monthly AWS costs with ROI (return on investment) analysis.
5. Execute: create an implementation timeline with a risk register.

Her board therefore starts with an inventory and ends with a timeline, and the cost projection comes after the service mapping.